**Worked example: three requests to Claude using Moda**

Suppose that a marketer is using Claude with the Moda design plugin and has a recent sales call and a written brief on hand. The three example prompts in Moda's Claude marketplace listing fit this situation, and each one leads to a different kind of output.

*First request:* "Turn this sales call into a follow-up deck." Here the call is the input and a presentation is the result.

*Second request:* "Make three Meta ad concepts in our brand." Meta ads belong to Moda's advertising and social formats, alongside social posts, carousels, images, and banners. If the marketer later wanted movement, Moda also lists animated posts, motion graphics, and video overlays.

*Third request:* "Create a one-page PDF from this brief." Documents are another Moda category, made up of sales one-pagers, ebooks, reports, and proposal PDFs. For an in-person event, the marketer could go on to ask for print-ready flyers, posters, or other event collateral.

Moda's term for the design workspace is the canvas, and twelve of the plugin's tools are named for it. Alongside `canvas_create`, `canvas_read`, `canvas_update`, and `canvas_delete` sit `canvas_edit`, `canvas_edit_image`, and `canvas_apply_markup`. The remaining five are `canvas_import_pages`, `canvas_list`, `canvas_search`, `canvas_screenshot`, and `canvas_share`.